Kwame has processed loan payments for years and is asked to confirm that a list of behaviors pulled from the bank's old program is right. He isn't a programmer, and he needs to know which items deserve his attention first.

The Code Modernization plugin for Claude Code presents each behavior as a business rule card. A card states one thing the system does, written as Given / When / Then, together with the file and line it comes from, so that a person can check it against the code.

Each rule also carries a priority. A P0 rule is one that would defeat the system's purpose, or be costly or irreversible, if it were wrong. Everything else is P1 or P2. Kwame can start with the P0 cards and ask an engineer to open the cited file and line wherever a card looks doubtful.